**Using a subfolder's skills in a sandboxed Code session**

To reach skills stored in a subfolder while Claude Code's sandbox is on, begin the Claude Desktop Code session in that subfolder. This became necessary with Claude Desktop v4.23118.1, released on 2026-11-09, which stopped skills in a subfolder's `.claude/skills` folder from loading in the course of a sandboxed session. The change applied only when the sandbox was turned on.